Before a Messages request can reference a local PDF by ID, the PDF has to be uploaded to the Claude Files API. In Python, that means passing a tuple of name, binary file handle and MIME type, then reading `id` from the result:

```python
uploaded = client.files.upload(
    file=("report.pdf", open("/path/to/report.pdf", "rb"), "application/pdf"),
)
file_id = uploaded.id
```

The method doing the work is the SDK's `client.files.upload`. Note that the attribute on the response is called `id`, while requests that use the file call the same value `file_id`.